While your clients are stopped for a rollback of self-hosted Claude Managed Agents, check which release the deployment is going back to. A target of 0.17.0 or anything earlier may refuse one particular beta, so the clients should no longer carry it when they start again. The beta to remove from them is `self-hosted-2026-12-01`.